Teams using Claude Code plugins (installable bundles of skills, subagents, hooks and MCP server configs) benefit from one central place to discover plugins, track their versions and get updates. Claude Code provides this through a shared source called a marketplace, and a team can add a private one. It is added a single time with `/plugin marketplace add your-org/claude-plugins`, substituting the team's own name, and installs from then on are resolved through that marketplace.